A brewery's batch-log agent runs each job in its own container, and the developer wants a job to reach its own session and nothing else. On a self-hosted Claude Managed Agents server, the credential that does this in production is the work item's secret, which the server honors for a single session.

The broader credential, `ANTHROPIC_ENVIRONMENT_KEY`, is accepted for every session in the environment. A container that held it would have access to all the other batches' sessions too, so it is never passed in.

The secret goes into a file that nobody but the container's user can read. `ANTHROPIC_WORK_SECRET_FILE` is set to that file's path, and the container then starts its worker, the process that runs the session's tools, with `ant beta:worker run`.